Three minutes after enabling automated review of her code-migration agents, an engineer at a developer-tools company still sees no results. She wonders whether the self-hosted Claude Managed Agents server has hung and considers restarting it.

A wait of this length is normal for risk detection, the self-hosted Claude Managed Agents feature that reviews recent agent sessions for risks. A check can take several minutes, and the **Risk detection** page in the console displays **Check running** until it finishes. Once the check ends, the page shows one row for each combination of risk and agent, so an agent with two different risks occupies two rows. High risk comes first, which means the engineer can work from the top of the page down. If the page shows an error, that is the case to troubleshoot.